An MCP tunnel is meant for Model Context Protocol (MCP) servers in a private network, so skip it when your server is already reachable from the internet. Connect Claude to that server directly in one of three ways: the Messages API MCP connector, the Claude Managed Agents MCP connector, or a custom connector in claude.ai. Tunnels themselves are available in Claude Enterprise and in research preview on Claude Platform.